# Workspace coverage in the Claude API's Telemetry Destinations

A telemetry destination, in the beta Telemetry Destinations endpoints of the Claude API, is an OpenTelemetry destination that an organization registers so that the API can export spans to it. Each destination covers some set of the organization's workspaces, and the type `BetaTelemetryDestinationWorkspaces` says which ones. It is a union of three variants:

- `BetaTelemetryDestinationWorkspacesAll`
- `BetaTelemetryDestinationWorkspacesInclude`
- `BetaTelemetryDestinationWorkspacesExclude`

Coverage is not exclusive. One workspace can be covered by several destinations at once, and every one of those destinations receives the workspace's spans for as long as that destination is enabled.

An `include` or `exclude` destination has a workspace list, and the API keeps that list apart from the destination object. Retrieving a destination returns its configuration, state and most recent delivery results, but the entries of the workspace list are not among them. A caller who wants to read the entries lists the destination's workspaces in a separate request.

There are two ways to change the list. A caller can add or remove a single workspace per request, or can send an update to the destination that replaces the entire list. Whichever method is used, a list holds at most 1,000 workspaces.